A hotel chain on a Team plan is putting Claude Desktop on front-desk PCs. The rollout coordinator hasn't trained receptionists on the coding or Cowork parts of the app and would rather leave those out for now.

Two Boolean system policy keys, available to administrators on Team or Enterprise plans, control this. `isClaudeCodeForDesktopEnabled` enables Claude Code access in desktop, and `secureVmFeaturesEnabled` enables Cowork access in desktop. The second name doesn't mention Cowork, so it is easy to miss. Both default to true, which means each must be set to false to turn access off. On Windows:

```powershell
New-Item -Path "HKLM:\SOFTWARE\Policies\Claude" -Force
Set-ItemProperty -Path "HKLM:\SOFTWARE\Policies\Claude" -Name "isClaudeCodeForDesktopEnabled" -Value 0 -Type DWord
Set-ItemProperty -Path "HKLM:\SOFTWARE\Policies\Claude" -Name "secureVmFeaturesEnabled" -Value 0 -Type DWord
```

For Macs, the same keys go in a configuration profile for the `com.anthropic.claudefordesktop` domain.